**Validating opaque tokens in an MCP server**

Some authorization servers issue opaque access tokens, and a Model Context Protocol (MCP) server, acting as an OAuth resource server, still has to validate them. The first thing to look for is an SDK or validation API from the authorization server, which the MCP server should use if one exists. To learn whether token introspection (RFC 7662) is supported, read the authorization server's metadata. A server that supports it publishes the endpoint there under the name `introspection_endpoint`.